The agent helper, the signed binary through which Claude Desktop on third-party (3P) runs chats, tasks, and Code sessions, may be blocked from launching by endpoint security software. This can happen where an organization runs binary-authorization or EDR software with path-based deny rules; Santa, CrowdStrike Falcon, and Microsoft Defender ASR are examples. A blocked helper doesn't stop the app itself: Claude Desktop opens normally and reads the managed configuration, while chats, tasks, and Code sessions fail to start.